Console Admin API keys, personal keys, and service account keys all share one default in a Claude Console organization: none of them can perform sensitive actions in the Admin API. Sensitive actions are requests that can change who has access, weaken the organization's protections, or move its data. Sending a key for one of them returns a 403 with `api_key_sensitive_actions_disabled`. An admin can lift the block by making an exception for API keys, but then anyone who finds a leaked key can perform those actions as well.